A request to update formulas in an Excel budget spreadsheet sounds related to a CSV analysis Agent Skill, yet it calls for Excel editing. A request for a Python script that uploads each CSV row to a Postgres database mentions CSV, yet the work is database ETL rather than analysis. Compare these with "What's the weather today?", which shares no keywords and is too easy, or "Write a fibonacci function", which is so plainly unrelated that it tests nothing. When checking that the skill stays unloaded, the last two are weak negative queries and the first two are strong ones, known as near-misses.